**Q: My team works in both Python and TypeScript. From what I can tell, the Daytona and Modal demos for self-hosted Claude Managed Agents use Python and the Vercel one uses TypeScript. Have I got that straight?**

You have. All three are webhook-started demos in Anthropic's claude-quickstarts repository, and each starts one sandbox per session:

- `daytona/` is a FastAPI app that starts a Daytona sandbox per session, running the Python SDK worker.
- `modal/` is a Modal app that starts a Modal Sandbox per session, with a per-session Volume at `/workspace`, running the same Python SDK worker.
- `vercel/` is a Vercel Function that starts a Vercel Sandbox per session, running the TypeScript SDK worker.